**Questions whose answer is spread across documents**

Consider asking "who works with people who worked on project X" over a pile of unstructured files. Each file holds only part of the answer, and RAG retrieval does not link those parts for you. What solves it is representing every entity as a node and every typed relation as an edge, so that a chain of reasoning steps turns into a walk through the structure. That structure is a knowledge graph, and Anthropic's Claude Cookbook guide "Knowledge graph construction with Claude" builds one for cross-document questions like this.